**Q: Setting end users aside, what did Claude change for the people developing Base44's own product?**

It widened what a very small team could take on. Anthropic's Base44 case study says Claude enabled that team to build and maintain a much broader surface area of functionality, meaning features, fixes and iterations, than would otherwise have been feasible at that stage of the company. The case study lists this result as scalability of product development. Base44, the natural-language app builder that is now part of Wix, therefore used Claude on both sides of its product. In the team's words: "Claude is central not just to how we build internally, but to the capabilities we expose directly to users."